**Gainsight (CS): querying and updating customer data through Claude**

Gainsight (CS) is a listing in the Claude marketplace, found at claude.com/marketplace/plugins/gainsight-cs. It connects Claude directly to Gainsight CS, and its tagline names three activities: "Query, write back and automate with real-time CS data."

The first activity is reading. According to the listing, a user can ask Claude in natural language about three kinds of information held in Gainsight CS: customer health scores, renewal timelines and product usage. A question about when a customer's renewal falls, for example, is a query on renewal timelines, and it is phrased in ordinary words.

The second activity is write-back, meaning that changes are sent from Claude to Gainsight so that data moves in both directions. The listing names four actions of this kind. Claude can update records, manage CTAs, log activities and build success plans.

Automation, the third word in the tagline, is tied in the listing to the context that the connection supplies. The listing describes that context as unified and real-time, and it says that with it a user's AI workflows can both identify actions and execute them. The scope it claims for those workflows is the user's "entire customer book of business," meaning all of the user's customers.